Before sending a consent form out for ethics review, a regulatory affairs associate wants a checklist of what patients must be told and which rules the process should cite.

The clinical-trial-protocol skill in Anthropic's anthropics/life-sciences repository lists the key elements of informed consent under 21 CFR 50.25. They are the research purpose, duration, procedures, experimental nature, risks and discomforts, benefits, alternatives, confidentiality, compensation (if applicable), voluntary participation, withdrawal rights, and contact information.

For compliance, the skill's Section 10.1 cites 21 CFR Part 50, ICH-GCP E6(R2), and IRB requirements, the IRB being the study's review board. US studies also need HIPAA Authorization. She can read her draft against the twelve elements one at a time, remembering that compensation is covered only where it applies, and then confirm that the protocol names those four sources of requirements.